**Uploaded input survives, generated output doesn't**

Picture a spreadsheet uploaded through the Files API and a chart that an agent generated from it during a Claude Managed Agents (beta) session. Delete the session and the spreadsheet remains, as do the agent, its environment, and any skills, vaults, and memory stores. The chart is gone permanently, because anything the session itself produced is scoped to that session and disappears with its filesystem. Downloading the chart has to come before session deletion.